# Design note: test setup for a service built on the Anthropic Python SDK

Our service calls the Claude API from Python. This note records how each kind of test controls the SDK's HTTP traffic.

**Integration tests use a test server behind a proxy.** The client is built with both addresses:

```python
from anthropic import Anthropic, DefaultHttpxClient

client = Anthropic(
    base_url="http://my.test.server.example.com:8083",
    http_client=DefaultHttpxClient(
        proxy="http://my.test.proxy.example.com",
    ),
)
```

Test runs that should leave the server address out of the code drop `base_url` and set the `ANTHROPIC_BASE_URL` environment variable, which is the SDK's alternative for that setting.

**Individual tests may vary the HTTP client.** When one request needs different HTTP settings, the test uses the per-request form, `client.with_options(http_client=DefaultHttpxClient(...))`.

**Unit tests mock with `respx`.** The SDK sends requests with `httpx2`, while `respx` patches `httpx`, so SDK calls are invisible to it by default. One call to `httpx2.alias_httpx()` solves this by making `import httpx` resolve to `httpx2` for the entire process, provided that it runs before the first `httpx` import.

**Rejected option: `conftest.py`.** The `respx` plugin imports `httpx` before `conftest.py` runs, as does the `pytest-httpx` plugin. We keep the call in our own module, `early_alias.py`, and start tests with `python -m pytest -p early_alias` so that it loads first.

**Production has the same ordering constraint.** Sentry's `httpx` integration and OpenTelemetry's `HTTPXClientInstrumentor` also patch `httpx`, so a process that uses them makes the alias call once at startup, before anything imports `httpx`.